The Scientific Problem Selection skill requires a settings check before an Organization Owner adds it for a Team or Enterprise organization in Claude.ai. The owner opens Organization settings, searches for "Skills", and clicks the first result. There, the owner makes sure that two switches are turned on: the one for skills and the one for code execution.